A comic-publishing platform stamps the same template on each new Google Cloud project: hold objects for a fixed period and keep deleted ones recoverable. A developer wants to put the bucket that Anthropic writes to inside such a project.

That template may conflict with customer-owned storage in Enterprise Frontier Safeguards (EFS, in beta). The bucket clears out Sealed Safety Data by itself, through its own lifecycle rules. An object is deleted after it is 28 days old, and permanent removal follows at least one day after that.

Two organization policies have to be checked before the Terraform setup file is applied. `constraints/storage.softDeletePolicySeconds` must allow the value 0. `constraints/storage.retentionPolicySeconds` must not apply to the project at all. The developer asks the cloud team to adjust both for the bucket's project, then waits up to 15 minutes for the change to take effect.